The `data-studio-freshness-and-performance` skill is part of Data Studio Skills - Automations.app, a Claude marketplace plugin for building and auditing Google Data Studio (formerly Looker Studio) dashboards. It diagnoses Data Studio reports that are stale, slow, or quota-limited. Its method is to isolate four factors: source lag, caching, query cost, and chart load.